A developer who wants one course that spans API access, prompting, tools, retrieval and agents while working with Claude on Vertex AI can find it on Claude Academy. Its eight modules address calling Claude through the API, evaluating prompts, prompt engineering techniques, tool use, Retrieval Augmented Generation, Claude's features, the Model Context Protocol, and agents and workflows. The course is titled "Claude with Google Cloud's Vertex AI".